**`user.custom_tool_result` in Claude Managed Agents**

`user.custom_tool_result` is the event that an app sends to answer a custom tool call in Claude Managed Agents. A custom tool, such as `show_chart` in the assistant-ui quickstart, is one that Managed Agents doesn't run, so the session parks until the app replies. Custom tools take a result and never a confirmation. Sending `user.tool_confirmation` for one returns a 400 error. That confirmation event is what the quickstart uses to allow or deny `bash` commands:

```json
{ "type": "user.tool_confirmation", "tool_use_id": "sevt_...", "result": "deny",
  "deny_message": "Not on this box." }
```